**Q: Root script syncing secrets for the Claude Code self-hosted Agent Proxy: where do the files go, and with what permissions?**

Write each value to `/run/agent-proxy-secrets/<id>`. The script, which you need for secret managers other than AWS Secrets Manager or Google Cloud Secret Manager, has to follow these rules:

* **Each file**: mode 600, owned by the proxy's account.
* **The directory**: mode 755, owned by `root:root`.
* **Writing**: create a temporary file in that same directory under `umask 077`, then move it into place.
* **Logging**: never log the values.

Once the files exist, name each one with `file:` in the `material` field of its entry in the proxy's secrets file, which tells the self-hosted Agent Proxy where to read the value.